**Before I spend a week rewriting the tool my Claude API agent calls, how do I prove that my eval would even notice?**

Test that the mechanism is wired, meaning that the score really depends on the thing you plan to change. It takes two runs:

1. Disable the tool and confirm that the score drops.
2. Enable the tool and confirm in the transcripts that it actually engages.

If the score barely moves either way, the eval isn't measuring the lever you plan to pull. The same test applies to anything else the score is supposed to depend on, such as a memory store or an instruction file.